Claude models, in the words of Cognition CEO Scott Wu, "have been ahead of the curve at being able to follow through and consistently work on a longer-running task." Wu was speaking about the Claude family in general, in a Q&A with Anthropic about Cognition's AI software engineer Devin. He contrasted this with what he generally sees in a lot of models, which after enough time get confused or forget what they were doing.